**Q: Daily summary listener, email-agent demo. The cron expression goes in the listener's config object, right?**

No. According to the listener-creator skill in the email-agent demo of Anthropic's claude-agent-sdk-demos repository, the cron schedule is not set in the listener file and must be configured separately in the scheduler. A scheduled listener, used for time-based actions such as daily summaries or weekly reports, only sets `event: "scheduled_time"` in its config. Its handler receives a `data` object holding a timestamp instead of an email:

```typescript
export const config: ListenerConfig = {
  id: "daily_summary",
  name: "Daily Email Summary",
  enabled: true,
  event: "scheduled_time"
  // Note: Cron schedule configured separately in scheduler
};

export async function handler(
  data: { timestamp: Date },
  context: ListenerContext
): Promise<void> {
  // Your scheduled logic here
  await context.notify("Good morning! Your daily summary...");
}
```